**Can Claude do anything useful with my retirement plan, or will it just give me generic tips?**

It can go well past generic tips. Claude Opus 5.5 can stress-test a personal financial plan, such as a retirement plan, by running it against a full range of possible outcomes. It follows each risk as it cascades through the rest of the plan, and it builds a working model that you can adjust yourself afterward.

One limit matters here: everything Claude Opus 5.5 produces comes from the documents and inputs you give it. Before you act on any strategy it suggests, go over it with a qualified financial professional, for example a fee-only financial planner or a CPA.